Five activity types cover what an attendee did on a call in Common Room. Someone who asked for a feature gets `UserInputSubmittedFeatureRequestAdded`, and someone who gave product feedback gets `UserInputProvidedProductFeedbackAdded`. Booking the next meeting is `UserInputBookedMeetingAdded`, attending a demo is `UserInputAttendedDemoAdded`, and attending another kind of meeting is `UserInputAttendedMeetingAdded`. Each activity has `occurredAt` set to the time of the meeting and a body of one or two sentences taken from the call record. The call-prep skill in the Common Room plugin proposes these per attendee, for creation with `commonroom_create_object`.